Kwame is threat-modeling a Model Context Protocol (MCP) client that deals with several authorization servers. One scenario bothers him: if just one of those servers turns hostile, could it trick the client into handing over credentials that a trustworthy server issued?

That scenario is a mix-up attack, described in RFC 9207 Section 1. The attacker controls one of the authorization servers the MCP client interacts with, and attempts to have the client send it an authorization code or token issued by a different, honest authorization server.

MCP treats the defense as required. In the MCP authorization specification, version 2026-07-28, the mitigation is specified under Authorization Response Validation. Kwame records the threat under its name, points the client team to RFC 9207 Section 1 for the attack, and makes implementing Authorization Response Validation a release requirement.